If the connection is lost halfway through a streamed Claude API response, the API's in-stream error message, the error event, never arrives. The error might also get past the branch meant for connection failures, which is `anthropic.APIConnectionError` in Python (latest SDK). A failure ahead of the stream's start behaves like a failed non-streaming call: branches such as `anthropic.EnforcedSpendLimitReachedError` for one code, `anthropic.RateLimitError` for other 429s and the connection branch apply as usual.